**Organization plugins in Claude Desktop SSH sessions**

A plugin that comes from your organization can lose its hooks in a Claude Desktop SSH session, because Desktop can omit hooks when it copies a plugin to the remote machine. One such case is when your computer or the remote machine runs Windows. For an organization plugin, ask your organization's administrator to define the hook on the remote machine. The option of installing the plugin on the remote machine yourself is meant for other plugins.